Picture a parent organization with three Claude Console organizations under it, one of which gets Enterprise Frontier Safeguards (EFS, in beta on Claude Platform). Activity recording starts in that one. Being its parent, or sharing a parent with it, doesn't extend the recording to the others. A separate rule does reach further: other eligible organizations linked to the same Verification Portal profile are included when the terms are accepted. The recording feature in both cases is the Compliance API.